"Which instructions do I follow?" asks the infrastructure lead at a fleet-telematics company. Its dispatch assistant reaches Claude through Claude Platform on AWS, a second region is planned on Google Cloud, and customers want a say in who holds their safety data.

The feature she needs is Enterprise Frontier Safeguards (EFS), which is in beta for customer traffic on select models. EFS stores customers' safety data in a bucket held by the vendor or the customer. The right steps depend on the exact platform:

- Claude Platform on AWS and Claude Models on Google Cloud (Anthropic managed) both use "Setup on other platforms."
- Amazon Bedrock uses "Offer Enterprise Frontier Safeguards on Amazon Bedrock."
- Claude Models on Google Cloud (Google managed) has its own Google Cloud setup steps for platforms.
- Any other platform where EFS can be offered means contacting the cloud provider's account team.

She must first confirm which Google Cloud variant is planned.